**Two wishes for Claude inside Word and Excel: I'd like it to know about things beyond the open file, and I'd like to reuse the way we do a recurring task. Is either possible?**

Both are, through Connectors and Skills. Claude for M365, the set of Claude-powered add-ins for Excel, PowerPoint, Word, and Outlook, supports them as ways to extend Claude. Together, Connectors and Skills add external context, which answers your first wish, and reusable task recipes, which answer the second. Those two feature names are the ones to look for when you set up the Microsoft 365 add-ins for this kind of use.